**Q: I'm new to this stuff. What do the "analytics" cookies on Anthropic's sites actually do, and does Claude need them to run?**

Anthropic's Services do not depend on them. Analytics cookies are one of three categories on Anthropic's websites, alongside necessary and marketing cookies, and Anthropic states that they are not necessary to deliver its Services.

Their job is to enhance how the Services perform. Anthropic gives two examples: analyzing website traffic or performance, and understanding how you interact with the website or the Services. If you want a say in how and when your personal data is shared or used, Anthropic provides privacy choices on its sites, and you can also enable global privacy controls in your browser.